**Plenty of things can be missing from a quote package. Why do only two of them block, while the rest just end up on a list?**

The `supplier-quote-request` skill in Claude for Manufacturing separates problems by where the harm lands and when it becomes visible. A revision mismatch and restricted data both cause harm somewhere other than where the mistake was made: with a supplier who built to the wrong print, or as a compliance exposure the plant carries. Neither is visible until much later, which is why the skill makes them gates rather than warnings. Everything else it finds goes on the missing-items list, and the user decides what to do. A missing lead-time requirement is the skill's contrasting example: it produces a worse bid, and that is visible immediately.